An environment whose sessions use a git host other than github.com, such as GitHub Enterprise Server, needs Claude Code self-hosted runners that reach git hosts with their own credentials. Getting there means dropping the proxy flag, supplying the runner with git credentials, opening the network path to each git host on port 443 or 22, and restarting the runners so they register anew. Sessions that failed earlier must then be started again. That sequence is how `--use-anthropic-git-proxy`, the Anthropic git proxy, is turned off in this public beta for Team and Enterprise plans.